**Three deployment targets, none listing Claude Mythos 5**

A hiking-guide startup has Claude Mythos 5 reserve backcountry campsites on park websites, calling the Claude API directly. An engineer drafts deployment templates for Amazon Bedrock (bedrock-runtime), Claude Platform on AWS, and Microsoft Foundry (hosted on Azure), copying the same model into each.

All three templates need changes. Reservations run through the browser use tool (`browser_toolset_20260801`), and Claude Mythos 5 is not listed for that tool on any of those platforms. On Amazon Bedrock (bedrock-runtime), she can switch to Claude Mythos 5.2 or Claude Mythos 5.1. The other two list no Mythos model, so they need another family, such as Claude Opus 5.5. To keep Claude Mythos 5, she can use a platform that lists it: the Claude API, Amazon Bedrock (the entry separate from bedrock-runtime), Microsoft Foundry (hosted on Anthropic), or Claude Models on Google Cloud (Anthropic managed or Google managed).